Sellers on a vintage furniture marketplace upload pictures straight from their cameras, and the Claude API drafts a description of each piece. Listings with one small picture work. A listing with a stack of huge scans and a long pasted auction catalog fails with HTTP 413.

That status carries the error type `request_too_large`. It appears when the request body exceeds the maximum size or when the image data is too large. It is not retryable, so the input has to shrink before it is sent again. The marketplace can compress or resize the images and split the large catalog into chunks. If sellers refine descriptions over a long chat, truncating the conversation history also reduces the size. Input that exceeds the model's context window is a separate error: a 400 `invalid_request_error` saying `prompt is too long`.